**Who is a scheduled job, as far as Claude Platform is concerned?**

The founder of a bookkeeping app for freelancers has an overnight process that sends invoices to Claude for categorizing. She wants it to run as something other than a person on her staff, and asks what identity and role it should have.

Workload Identity Federation (WIF) provides this through the service account, recognizable by its `svac_...` ID. When a workload trades its identity token for a federated token, that token acts as a service account: a non-human identity within the organization. When creating one through the Admin API, give `organization_role` the value `developer`. The create request authenticates with an OAuth access token that has the `org:admin` scope, not with an Admin API key. A federation rule then names the `svac_...` ID as its target, and the account must belong to a workspace before federated tokens can act there.